**The `files[]` body parameter of Create Plugin**

`files[]` carries the version's files in a Create Plugin request (`POST /v1/organizations/plugins`, Claude Plugins API, Claude Enterprise organizations only). It takes one of two forms. In the first, every file is its own part, and the part's filename is the file's path within the Plugin, for example `skills/review-pr/SKILL.md`. In the second, a single `.zip` or `.plugin` archive holds all the files. Either way, the upload must include the Plugin's manifest, `.claude-plugin/plugin.json`.